**Blocked**, the strictest user setting for Web Search or Web Fetch in Claude Desktop on third-party (3P), removes that one tool for the user who selects it. Shell commands and browser tools still reach whatever the organization's configuration allows. Like any user setting for these tools, it is a preference, and the user can change it back at any time. Administrators who need a restriction that holds for everyone add the web tools to `disabledBuiltinTools`.